An analyst building a usage dashboard for a railway property division reads a finished sublease summary and compares it with Anthropic's published figure of 6,200 output tokens per summary. The visible text seems too short to account for that many.

The figure isn't limited to the visible summary. Output counts in Anthropic's legal summarization cost estimate include thinking tokens: 6,200 per summary on Claude Opus 5.5 and 3,100 on Claude Haiku 5.5.

Those token counts are based on a real run of Anthropic's example sublease prompt on its sample agreement. On both models, that request used about 105,000 input tokens, which works out to roughly 1 token per 2.8 characters. The estimate then applies that rate to a 300,000-character agreement.

Since output length varies by document and between runs, the dashboard should compute cost from each response's own token counts and treat 6,200 and 3,100 as reference points.